Whether scripts outlive a problem in Claude Managed Agents (beta) with async tools depends on how the problem is classed. If the server ends the thread's scripts and closes their calls at the error itself, the error is of the kind that isn't a stop, such as an `exhausted` error raised because the thread isn't allowed to run. If the scripts remain open and keep working, that matches what follows most stops, such as a `billing_error` on the primary thread. An `exhausted` error is a `session.error` event with `retry_status` of type `exhausted`.